A house, a room, a website, a brand sheet and a wedding invitation are the five settings in which Claude can display a palette, with the hex code of every color included. Alongside that view, Claude states the purpose of each color. These abilities are described on the claude.com marketplace page for Color Palette Generator, the plugin that Pagespool makes.